A JSON copy of a conversation from the standalone Claude Science app comes from the chat's own menu, where you pick **Export session** and then **Download**. Each export covers a single chat. None of the files are packed into that JSON, so download them as a separate step. This only works for someone who can still get into the standalone app, and it isn't required for moving work to Claude at claude.ai/move-claude-science.